`DELETE` requests in the Claude Tag API return `404` when repeated, because the first request already removed the resource. Retrying a delete is therefore safe. For Bundle credentials, a `404` has one more possible cause: once a person replaces the credential's secret in claude.ai, that credential's ID returns `404` as well. The API is in beta and available only to Claude Enterprise organizations.